**Q: We have a tight latency target, so Claude Opus 4.7 runs at `low` effort. It skims over multistep problems. Any options?**

There are two, in order of preference. The recommended remedy for shallow reasoning on complex problems with Claude Opus 4.7 is a higher effort level, not prompt workarounds. Effort is the `output_config.effort` request setting that governs how many tokens the model spends, so check first whether a higher level still meets your target.

When latency forces you to stay low, add targeted guidance to the prompt, for example:

```text
This task involves multistep reasoning. Think carefully before responding.
```

Treat that line as the fallback. Claude Opus 4.7 respects effort levels more strictly than Claude Opus 4.6, especially at `low` and `medium`, and `low` is best suited to short, scoped tasks.